Organizing a knowledge base for an AI voice agent takes three kinds of tool. Making or removing the knowledge base uses `create_knowledge_base` and `delete_knowledge_base`. Changing its contents uses `add_knowledge_base_files`, `add_knowledge_base_item` and `delete_knowledge_base_items`. Linking it to an agent, or unlinking it, uses `attach_knowledge_base_to_agent` and `detach_knowledge_base_from_agent`. These seven tools appear on the Claude marketplace listing for the Synthflow connector, which brings a user's Synthflow voice agent workspace into their assistant.